**Attributes of `anthropic.sessions.create`**

`anthropic.sessions.create` is the OpenTelemetry span for a request that creates a Managed Agents session. It has four string attributes that describe the session. `gen_ai.agent.id` is the ID of the agent that the session was created from, and `gen_ai.agent.name` is that agent's name. `gen_ai.request.model` is the agent's model, which runs the primary thread. `anthropic.session.environment.id` identifies the session's environment. When the request fails, the Anthropic SDK's span omits `gen_ai.agent.name` and `gen_ai.request.model`.